Access gated by verification, with no change in specifications or price, is the whole difference between two Claude models on the Claude Platform. An organization first finds the Anthropic verification program that covers its use case, for example the Cyber Verification Program, and applies to it. Unverified organizations cannot use the gated model. Those that are verified get the same model as Claude Fable 5.1, with the same 1M-token context window, 128K-token maximum output and rates, under the name Claude Mythos 5.1.